**A tiny input count beside a huge system prompt**

A dashboard that plots input size for Claude Messages API calls can show only a handful of tokens even though each request carries a long cached system message. Nothing is missing. The small figure is the user message alone, reported as `input_tokens` on every request. The system message is counted separately by prompt caching: as a write in `cache_creation_input_tokens` the first time, when reads are 0, and as a read in `cache_read_input_tokens` on requests within the cache lifetime, when writes are 0.